**Decision guide: has the buyer chosen a bid?**

The supplier-quote-request skill in the Claude for Manufacturing plugin compares supplier bids and recommends one, but it records a sourcing decision only under narrow conditions. The buyer must state the decision, must do so after the comparison was on screen, and must name a supplier on that comparison. The table shows how the skill tells Claude to read common situations.

| What the buyer does | How it is treated |
|---|---|
| Views an option or switches a quantity break on a page | Nothing is sent, placed or recorded. |
| Says which option to discuss next | No selection is recorded. |
| Says "Pursue Example Finishing" | This is a next step, not a selection. |
| Says "Go ahead" or "do what you think" | Generic continuation gets the comparison and the next-step question. |
| Says "pick the cheapest" before any comparison was shown | This also gets the comparison and the question. |
| Says *"Go with Example Finishing at both breaks."* after seeing the comparison | This is a decision, recorded with the buyer's name. |

The first two rows come from the principle "Looking is not choosing." The third concerns the question that ends a recommendation: *"Pursue <supplier>, look into the alternatives, or ask the suppliers to clarify?"* Whichever option the buyer picks expresses a preference about what to do next and is never a selection or an award.

Until the last row is reached, the recommendation remains only a recommendation. The skill bars Claude from describing an unchosen bid as *awarded*, *selected*, *chosen* or *placed*, and from drafting an award notice ahead of the buyer's choice. A recorded decision is protected afterward as well: a revised comparison never overwrites it, and the earlier comparison stays recoverable.